**How long does a memory's change history last?**

Thirty days from the time of writing is the baseline for each snapshot in a Claude Managed Agents memory store (beta storage that spans sessions). Age alone does not remove a live memory's most recent snapshots, which are always retained. A style rule last edited several months ago might therefore still show history from well outside the 30-day range. The snapshots governed by this rule are memory versions, the immutable records with `memver_...` IDs that every mutation creates.